**From two tokens to a live schedule**

Before the schedule is unpaused, which is the last step, a user collects two credentials: a Slack bot token from the app created by the one-click link, then a read-only GitHub token. Next comes `.env`, followed by `agents/setup.sh`. The user then writes `preferences.md`, loads it with `scripts/seed-preferences.sh`, and tries a run with `scripts/run.sh`. This sequence sets up the Daily brief quickstart, a scheduled Claude Managed Agents deployment in anthropics/claude-quickstarts.